# An afternoon with a second workspace: a debugging log

*Notes from a developer using the latest version of the `ant` CLI in bash. No key or token is piped to any command.*

**14:05** I need a second workspace. My `default` sign-in can't reach it, because an interactive token is scoped to one workspace at most. I ran `ant auth login --profile other-ws` and chose the workspace in the browser. Passing `--workspace-id` would have skipped that picker.

**14:12** Tried this:

```bash
ANTHROPIC_PROFILE=other-ws ant models list
```

A note appeared on stderr saying an environment credential was used. An old `ANTHROPIC_API_KEY` is exported in this shell. That variable, like `ANTHROPIC_AUTH_TOKEN`, beats both `ANTHROPIC_PROFILE` and the active profile.

**14:16** Ran `ant auth status`, which exists for this kind of mix-up. It reports the selected credential source (API key variable, OAuth sign-in, federation, Google Cloud, or profile), the active profile, the workspace of the active token, and the configuration directory paths. The selected source was the API key variable.

**14:20** Switched to the flag, which ignores both credential variables:

```bash
ant --profile other-ws models list
```

**14:28** This shell also exports `ANTHROPIC_BASE_URL`, one of two ways to point `ant` at a different API host (the other is `--base-url`). With `--profile` the variable is ignored. The order becomes `--base-url`, then the profile's `base_url`, then `https://api.anthropic.com`. My new profile has no `base_url` and I passed no flag, so the 14:20 request went to `https://api.anthropic.com`. To reach the other host under this profile, I'll add `--base-url`.